Lint output gets pasted into the chat by hand whenever an agent edits the code of a greenhouse irrigation controller. The developer would rather have the agent ask for a lint run itself, at the moment it needs one.

A custom tool in Claude Managed Agents (beta header `managed-agents-2026-04-01`) covers this. It is a developer-defined entry in the `tools` array of `POST /v1/agents`:

```json
{
  "type": "custom",
  "name": "run_linter",
  "description": "Run the project linter on a file",
  "input_schema": {
    "type": "object",
    "properties": {
      "file_path": { "type": "string", "description": "Path to lint" }
    },
    "required": ["file_path"]
  },
  "permission_policy": { "type": "auto" }
}
```

When the agent calls `run_linter` and the call is allowed, the developer's own code runs the linter and posts the output back as a `user.custom_tool_result` event. Under the `auto` permission policy a call can pause for approval. If nobody is watching the run, the answer to a paused call is `deny`. Answering `allow` to every paused call is never right.